**How to review prompts before a fold, following the support-desk plan**

The "Prompt notes" in the support-desk example plan of anthropics/single-agent-loop-kit (audit dated 2026-10-08) record what the fold step needs from each prompt: hard limits that belong in tools, persona to drop, instructions about other agents, and router rules that conflict. A fold moves a subagent's work into the main agent. The notes can be followed as a sequence of checks.

1. **Check where hard limits are enforced.** The returns prompt says "NEVER create a return unless eligible", but the audit found that only the prompt enforced it, because `backend.create_return` did not check. The plan calls for moving the limit into the tool and for putting the return reason list into the tool schema as an enum.
2. **Look for other rules a tool could carry.** The account rule "never print a full street address" is an output rule, and the plan suggests considering a tool that returns a masked address so it cannot leak. The diagnostics rule "WARN lines are informational, ERR lines matter" is a filter rule that could live in the log tool.
3. **Drop persona and old scaffolding.** The returns persona "Remy" and its forced greeting are to go. The plan labels "Think step by step", found in the returns and router prompts, old-model scaffolding.
4. **Mark instructions about other agents.** The orders line "Do not speculate about delivery dates. That is the shipping team's job" goes away with the merge of orders and shipping.
5. **List router conflicts.** The plan flags orders before shipping versus shipping first for timing, returns first versus cross-domain requests, and "concise" versus a mandatory closing line. The router's "MUST NEVER answer yourself" rule is removed at the first fold.